A platform engineer at a logistics company maintains several agents on the Claude API platform. Her team tracks changes to them in a shared spreadsheet that nobody keeps current, and one agent has now vanished without a matching row.

The Claude Compliance API activity feed can replace the spreadsheet, because it logs agent lifecycle events on the API platform. She calls `GET /v1/compliance/activities` and filters with the optional `activity_types[]` array. Four values cover agents themselves: `platform_agent_created`, `platform_agent_updated`, `platform_agent_archived` and `platform_agent_deleted`. Archiving and deletion are separate types, so checking both tells her which one happened to the missing agent.

```http
GET /v1/compliance/activities?activity_types[]=platform_agent_deleted
```

The `activity_types[]` filter cannot be combined with `exclude_activity_types[]` in the same request.